# Questions and answers: EFS storage on Claude Models on Google Cloud (Anthropic managed)

Enterprise Frontier Safeguards (EFS) is in beta. Its customer-owned storage option keeps a workspace's Sealed Safety Data in a Cloud Storage bucket in your own account. The answers below concern the Claude Console on Claude Models on Google Cloud (Anthropic managed).

**Where is the bucket chosen?**
On the workspace's Data retention page, select the **Enterprise Frontier Safeguards** card, choose the bucket under **Sealed Safety Data storage**, and save.

**The save failed although Sealed Safety Data storage was set. What else is required?**
This platform also needs a bucket under **Safety Case and Transcript storage**, and leaving it unselected makes the save fail.

**That setting isn't on the page. Is it fine to save anyway?**
Contact your Anthropic account team before saving.

**Anthropic refused the bucket on save. Should we connect another?**
Get in touch with the account team before connecting a replacement.

**Our organization has Legacy Zero Data Retention. Does the procedure change?**
Yes. Use a new workspace, and pick the **Enterprise Frontier Safeguards** card and the bucket while you create it. Because Sealed Safety Data might land in Anthropic-managed storage at first, discuss the move with your account team before selecting the bucket.

**Can the workspace's customer-managed key be the bucket's key?**
Use a separate key. Choose with care, since attaching a customer-managed key to a workspace can't be undone.